**Scoring Claude's summaries against a custom rubric**

Accuracy, completeness and coherence are qualities that a legal team may want scored for each summary generated through the Claude API. One way to get those scores is to write a rubric that reflects the team's own requirements and have a large language model, Claude for example, evaluate the summaries against it. Because the rubric is adjustable, it can center on the key factors for that use case. The name for this approach is LLM-based grading.